**Q: Sometimes my bot fails to get into a Zoom meeting on the first go. What retry policy is suggested for production?**

The Zoom plugin's Linux transcription bot guide (anthropics/knowledge-work-plugins) lists a join-retry function among its production patterns:

```cpp
bool joinMeetingWithRetry(int max_attempts = 5, int retry_interval_ms = 60000)
```

With the default arguments, the function tries to join up to 5 times and sleeps 60000 milliseconds, or 60 seconds, between attempts. The sleep sits inside the check `if (attempt < max_attempts)`, so no wait follows the last attempt. A successful join returns true immediately. If every attempt fails, the function prints a `[JOIN] Failed after` message with the attempt count to `std::cerr` and returns false. Both numbers are parameters, so a caller can pass other values.